Mid-conversation system messages (`role: "system"` entries in the Claude API's `messages[]` that carry operator instructions) are supported by these models, grouped by family:

- Claude Opus: 4.8, 5, 5.5 and 5.6
- Claude Fable: 5, 5.1 and 5.2
- Claude Mythos: 5, 5.1 and 5.2
- Claude Sonnet: 5.5 and 5.6, but not Claude Sonnet 5
- Claude Haiku: 5.5

The model alone does not settle the question, because support also depends on the platform that serves the request. No beta header is involved.